**Q: Where does Claude for Desktop keep its MCP server settings? I went looking and couldn't find any config file.**

Claude for Desktop's Model Context Protocol (MCP) servers are configured in `claude_desktop_config.json`. The location depends on the operating system:

- macOS: `~/Library/Application Support/Claude/claude_desktop_config.json`
- Linux: `~/.config/Claude/claude_desktop_config.json`
- Windows: `$env:AppData\Claude\claude_desktop_config.json`

The file may not exist yet, and in that case you must create it at that path yourself. Any text editor works. With VS Code installed, this command opens it on macOS, where the space in the folder name is escaped:

```bash
code ~/Library/Application\ Support/Claude/claude_desktop_config.json
```

On Windows, the PowerShell equivalent is `code $env:AppData\Claude\claude_desktop_config.json`.